A head of developer tooling learns that engineers have been copying add-ons for Claude Code into their home directories and running a spread of old versions. He wants every extension to come from one approved place.

Anthropic's AI-native SDLC playbook (August 21, 2026) includes these keys in its example managed settings:

```json
"disableSideloadFlags": true,
"allowManagedMcpServersOnly": true,
"strictKnownMarketplaces": [ { "source": "github", "repo": "example-corp/approved-plugins" } ],
"requiredMinimumVersion": "2.1.193"
```

According to the playbook, `disableSideloadFlags` and `strictKnownMarketplaces` together mean every skill, agent, hook and MCP server on an engineer's machine arrived through the organization's approved plugin marketplace, never from a home directory. `allowManagedMcpServersOnly` makes the agent's tool surface an allowlist owned by the platform team. `requiredMinimumVersion` refuses to start on a version below the approved floor, so the controls are enforced by a build the organization has assessed.